Prompt cache reads on Claude Platform are priced as a share of each model's base input price, and the share varies by model. It is 2.5% on Claude Fable 5.2, Claude Mythos 5.2, Claude Fable 5.1 and Claude Mythos 5.1. It is 5% on Claude Opus 5.6, Claude Opus 5.5, Claude Sonnet 5.6 and Claude Sonnet 5.5. Other models, such as Claude Opus 4.8, charge 10%.